**Prohibitions in the tax-prep skill: books, filing and payees**

Anthropic's small-business plugin, published in the GitHub repository anthropics/knowledge-work-plugins, includes a skill called tax-prep. A skill is a set of written instructions that Claude follows for one kind of job. This one runs two other skills in order: `month-end-prep` confirms that the books are closed and reconciled, and `tax-season-organizer` then builds a quarterly estimated payment or a year-end 1099-NEC list from those closed numbers. The tax math is US federal.

That order exists for one purpose. The skill tells Claude not to calculate a tax number off unreconciled books, and it adds: "That is the entire reason this is a chain."

Putting the books first does not mean repeating finished work. A month counts as closed when it is reconciled, has no open flagged items and has its packet produced. Claude is told not to re-close such a month. It should verify the month and move on.

Two further rules limit what the results can be used for. Claude is not to give tax advice, and it is not to file anything, ever. Every output is preparation material for a CPA (the owner's accountant) and says so in its header, which reads "Prepared for review by your accountant — not tax advice."

Payee names are another place where the skill reserves judgment for a person. Claude must not merge payees automatically. The skill illustrates the rule with "John Smith" and "John A. Smith", which differ only by a middle initial. A pair like this gets flagged so that a human decides whether the two names belong together.